# Memo to export readers: four gaps to know about

This memo accompanies exports of claude.ai content that a Claude Enterprise organization pulls through the Compliance API. It lists material that a reader may look for and not find.

**Original uploads.** A document attached to a chat may exist only as text. Word files, PowerPoint files and some PDFs are examples of documents that claude.ai can store as extracted text, and the export then holds that text under the name the user gave the file. No call recovers the original in that case. An exported image may similarly be a processed copy.

**Discussion and history in Claude Docs.** Downloading Claude Docs documents through the Compliance API is in beta. Each download is a ZIP archive of the document's current text, with one Word (.docx) file per tab that holds text. Comments are absent, as are files uploaded to the document and its edit history.

**The inner work of subagents.** A chat can continue in a session in the cloud, where Claude may delegate a task to a subagent. Get chat messages shows the delegation, the result, and whatever files and artifacts the subagent creates or sends. Its remaining tool calls, connector and web calls included, sit in the remote session transcript, and nothing there labels them as coming from a subagent. If the subagent runs a skill or another subagent, the calls inside are not always returned.

**Network connections.** The API offers no list of the connections that a cloud session attempts. What can be known about network activity comes from returned tool calls and their results, which appear in chat messages as `tool_use` and `tool_result` blocks.